**Q: New to the Claude API here. How can I quickly tell whether prompt caching is actually working in my app?**

Three checks cover it:

1. **Breakpoints are set.** Your requests need cache breakpoints in place.
2. **The cached prefix holds no dynamic content.** The prefix is the leading part of the prompt that gets cached, and it shouldn't include anything that changes from one request to the next.
3. **Responses show cache reads.** The usage field `cache_read_input_tokens` should be nonzero.

The first two checks look at how you build requests, and the third looks at what the API reports back. Do all three, because the most common caching failure is silent invalidation, which you only find by looking.